A graduate student wants the unencoded frames of a lecturer's shared screen for an image analysis project. Her draft creates a renderer and subscribes straight away, and she asks a labmate whether any step has to come before that.

One does. According to the Windows Meeting SDK share capture example in the partner-built Zoom plugin, found in Anthropic's knowledge-work-plugins repository, `IMeetingRecordingController::StartRawRecording()` must be called first, because raw recording is required for raw data access. The recording controller, `g_recordController` below, comes from `GetMeetingRecordingController()` on the meeting service. The call returns an `SDKError`, and the example stops right there, before creating a renderer, unless the result is `SDKERR_SUCCESS`.

```cpp
// Start raw recording first (required for raw data access)
SDKError err = g_recordController->StartRawRecording();
if (err != SDKERR_SUCCESS) {
    std::cerr << "Failed to start raw recording: " << err << std::endl;
    return;
}
```